A keystroke typed while switching back to the terminal could answer a confirmation by accident, and Claude Code 2.1.281 guards against that by briefly disabling the options again once the window regains focus. The same version avoids repeat work on attachments, reusing connections and passing over files the session already fetched. Both changes belong to Claude Code's Remote Control feature: its confirmation and its attachment downloads.